**Choosing how tool calls are handled in the TypeScript Agent SDK**

To have file edits accepted automatically, pick `"acceptEdits"`. For a planning mode in which Claude explores and plans, pick `"plan"`. Calls that would otherwise prompt are denied under `"dontAsk"`, while `"auto"` has a model classifier review actions such as shell commands and network requests. Most permission checks are skipped under `"bypassPermissions"`, although certain controls remain in force, and `"default"` gives standard permission behavior. These six strings make up the TypeScript Agent SDK's `PermissionMode` type.

```typescript
const mode: PermissionMode = "dontAsk";
```